**Q: We're moving our Go service to a service account key that's scoped to the whole organization. Is swapping the key enough, or do Claude API requests need something extra?**

They need one more thing: the workspace ID. When your Claude API key is a personal key or a service account key scoped to the organization, set the workspace ID in the `anthropic-workspace-id` request header. That header identifies the workspace for the request.

The condition is the key's type and scope, so it covers your new service account key and would equally cover a personal key scoped to the organization. The Anthropic Go SDK has a per-request option for selecting the workspace, so you can make the choice on each call.